**I used up my limit chatting on claude.ai, so I figured I'd switch over to Claude Code or the desktop app and carry on there. They have separate allowances, don't they?**

They don't. Your usage on claude.ai, in Claude Code and in Claude Desktop all counts toward the same usage limit. Moving from the website to Claude Desktop or Claude Code won't give you a fresh allowance, and a long Claude Code session reduces what remains for chats on claude.ai. If you've reached the limit, you can use Claude again once it resets. On paid plans, including Pro, Max, Ultra, Team and seat-based Enterprise, purchasing usage credits is a way to increase your usage.